**What belongs in `metrics.md`?**

*New here. An eval hill-climbing flow for our Claude app has a `metrics.md` file. The scores already sit in `results.jsonl`, so what is this one for?*

It covers metrics that are aggregates by nature. Rows can carry anything measured per row, but some numbers are computed across cases, inter-rep consistency being the standard example, and no single row can hold them. For those, write a comparison table in `metrics.md` with the value for each variant.

The full report viewer renders that table. A sentence such as "variant 3 was more consistent" doesn't satisfy the rule that every deciding number is on the record; the table puts the actual comparison where a reader of the flow directory can verify it.